**Design note: seeing and limiting Claude API spend across several projects**

*Context.* One organization runs three projects on the Claude API: a support bot, a document summarizer and an internal search tool. The engineering lead wants to know what each project costs, to cap it, and to lower the bill where prompts repeat. Four additions from 2024 map onto these goals.

*Visibility.* The Developer Console received Usage and Cost tabs on June 27, 2024. They reported API usage and billing along three dimensions: dollar amount, token count and API key. If every project has its own key, the per-key breakdown shows which project is spending.

*Headroom.* A Rate Limits tab arrived in the Developer Console on the same day, June 27, 2024. It displayed the API rate limits currently in force, which is the figure to check before planning more traffic.

*Control.* Those three tabs were for viewing. The means to set limits by project came with Workspaces, added to the Developer Console on September 10, 2024. Workspaces allowed custom spend or rate limits, grouping of API keys, usage tracking by project, and access control through user roles. The design therefore gives each of the three projects a Workspace that holds its keys and carries its own spend limit.

*Reduction.* The summarizer sends the same long instructions with every request. Prompt caching, which means caching and reusing prompts, entered beta in the Claude API on August 14, 2024, with stated savings of up to 90 percent in cost and up to 80 percent in latency. Both numbers are upper bounds, so the plan treats them as ceilings and measures the real effect in the Cost tab. Prompt caching became available without a beta header on December 17, 2024.